**`httpx2` counts from 2.0**

`httpx2`, the HTTP dependency of the `anthropic` Python SDK 1.x, is numbered independently of `httpx`, the library it was forked from. Its version line opens at 2.0. A specifier taken from an earlier `httpx` pin, `>=0.27` for instance, is therefore wrong for it. Two options are correct: declare `httpx2>=2.0`, or match the version that `anthropic` resolved. The releases can be listed with:

```
pip index versions httpx2
```